# Change-impact matrix: does this action delete remote session transcripts?

Remote sessions in the Compliance API include Cowork in the cloud, Claude Tag, and the new projects experience. Transcripts of Cowork in the cloud and of Claude Tag have no default retention period, so their availability mostly depends on actions like the ones below. The matrix applies to Claude Enterprise organizations.

| Action | Effect on transcripts |
| --- | --- |
| A chat is deleted | Cloud sessions that Claude started from it are deleted |
| The custom conversation retention period deletes a chat | Same result as the row above |
| A scheduled task is deleted | Sessions started by its runs are deleted |
| A user deletes a project in the new projects experience | Sessions of its conversation and threads are deleted |
| That project is deleted through the Compliance API | Its remote sessions are deleted |
| A channel is removed from Claude Tag | Claude Tag transcripts are deleted, apart from what a channel removal leaves |
| A channel is deleted in Slack | Claude Tag transcripts are deleted |
| A Slack workspace or Enterprise Grid is disconnected | Claude Tag transcripts are deleted |
| The Slack app is uninstalled from a workspace | Claude Tag transcripts are deleted |
| The organization-wide installation is removed from an Enterprise Grid | Claude Tag transcripts stay |

Two rows mention an Enterprise Grid and have opposite outcomes. Disconnecting the Grid deletes transcripts, and removing its organization-wide installation leaves them in place.

The second row is easy to overlook because nobody acts at the moment of deletion. An organization with a custom conversation retention period can lose a chat-started cloud session when the chat ages out.

For the Slack rows, put an export step ahead of the change: save any Claude Tag transcript you must keep before removing a channel or disconnecting a workspace.